Code that adds project names to a Usage and Cost Analytics API report grouped by project (in beta for Claude Enterprise organizations with access to project tags) must use its own SDK's capitalization. Go and C# programs compare the report's `ClaudeProjectID` with `ProjectID` from Get Chat Project Usage or Get Project Usage and read `ProjectName`. In PHP, the fields are `claudeProjectID`, `projectID` and `projectName`. Java uses `claudeProjectId`, `projectId` and `projectName`. These correspond, in order, to the API fields `claude_project_id`, `project_id` and `project_name`.